**Which tool_use_id carries the delayed output?**

*I figured the real output of my async tool should be returned as the result of the `wait` call, since I already answered the original call once. Is that right?*

It isn't. With async tools on the Claude Messages API (Claude Opus 4.8 and newer models), the original call gets answered again. The late result, meaning a result sent after the first one, is a second `tool_result` block with the same `tool_use_id` as the original call. The `wait` call has a separate ID and gets a separate answer.

Suppose `run_tests` was `toolu_01`, first answered with `status: "running"`, and `wait` was `toolu_02`:

```json
{ "role": "user", "content": [
  { "type": "tool_result", "tool_use_id": "toolu_02", "content": "A result arrived." },
  { "type": "tool_result", "tool_use_id": "toolu_01", "content": "227 passed, 1 failed: test_login" }
] }
```

The test outcome sits under `toolu_01`, which now appears in two results.